**Finding which artifacts you hearted in Claude**

To review when they gave hearts to artifacts, a Claude user can look in their data export, where each heart is recorded with the time it was given. An artifact that remains public has its link alongside; one that is no longer public does not. The same export holds the user's Claude profile and lists the artifacts they added, or asked to add, to their profile or Explore.